A document-transcription company has had a Zero Data Retention (ZDR) arrangement with Anthropic on its organization for some time. An administrator now tries to switch on HIPAA readiness in that same organization and assumes that adding a new workspace will keep the two setups apart.

On Claude Platform on AWS, the Anthropic-operated service accessed through an AWS account, the separation happens at the organization level. Enabling HIPAA readiness in the Claude Console requires an organization without ZDR. A company that already has ZDR must set up a separate organization in another AWS account.

That second organization needs an active private offer for Claude Platform on AWS as well. After accepting it, the administrator signs in to the Claude Console with the Admin role and looks for the **HIPAA compliance** card, which can take a day or more to appear.